**Q: I route traffic across several Claude models with the Python SDK. Can I hard-code one `thinking` setting and assume it acts the same everywhere?**

Don't assume that. The `thinking` field of the Messages API configures how Claude reasons before answering, and three things about it depend on the model: the default, the values that are accepted, and what each value does. For example, `{"type": "disabled"}` is accepted by only a few models, and extended thinking, which uses a fixed token budget, is deprecated and belongs to earlier models.

Store the setting per model and confirm each one. This pairing works for Claude Opus 5.6:

```python
import anthropic

client = anthropic.Anthropic()

response = client.messages.create(
    model="claude-opus-5-6",
    max_tokens=16000,
    thinking={"type": "adaptive", "display": "summarized"},
    messages=[{"role": "user", "content": "Compare two retry strategies."}],
)
```